A board presentation on growth relative to the economy needs a visual for the deck and points to speak to. Claude Cowork can produce both from a company's board decks and FRED economic indicators. The visual arrives as a PNG comparison chart that can go into the deck, and the discussion material arrives as a Markdown summary of talking points. In one example run the files were named `Revenue-vs-Economy-Chart.png` and `Economic-Context-Summary.md`.